Having no long-lived key to store is the advantage offered to Claude API workloads that have an identity provider. When such a workload still reads a legacy workspace key, a Developer API key that acts as no one and keeps working after its creators leave, issuing another API key is not the recommended fix. The method to adopt is Workload Identity Federation. Check the condition first: this choice is for code whose environment provides an identity provider.